**The file from the last assignment won't load**

Marcus, an engineer, has several zip files of Claude Desktop data on a drive, one of them made while he was signed in at a previous agency. Setting up his new workstation, he picks a file to load and reads "That export was made in another organization."

In Claude Desktop connected to Claude for Government, an exported zip file carries the ID of the tenant it was exported in as a label. The import checks that this label matches the tenant he's signed in to, and the message appears when the zip file wasn't exported in that tenant. The remedy is to choose a zip file that was exported in his tenant. To pick it in an organization that also has the web app import, Marcus clicks **Choose file…** in the **From another computer** row.